A freelance bookkeeper linked her client's Xero account herself, then noticed a second Xero entry after installing Anthropic's Small Business plugin. She asks whether both must be authorized.

One is enough. The plugin's connector map explains that a product can appear twice: as the owner's own connector and as the plugin's manifest registration of it, named in the form `small-business:<name>`. The two count as one connector, and a gate, meaning a skill's connector requirement, opens if either is authorized. The rule is set out in the shared file `connector-neutrality.md` under "One connector, two registrations."

The map also covers how skills call a connector correctly. Some connectors require parameter shapes that their tool descriptions do not make obvious. These are collected in the shared file `connector-call-shapes.md`, and a skill reads the row for a connector before its first call to it.